Mei builds a sales dashboard that appears in Claude conversations as an MCP App. Several copies pile up as Claude calls her tool again, and she wants each copy to learn its place in line and tell the others.

The supersession pattern handles this in TypeScript with `@modelcontextprotocol/ext-apps`. Her server puts `createdAt` (server time) and `seq` (a counter) in the tool result. The widget registers its `toolresult` listener first and calls `app.connect()` afterwards:

```ts
app.addEventListener("toolresult", (params) => {
  const sc = params.structuredContent as
    { createdAt?: number; seq?: number } | undefined;
  if (sc && Number.isFinite(sc.createdAt)) {
    orderKey = sc.createdAt;
    seq = Number.isFinite(sc.seq) ? sc.seq : undefined;
    keyFinalized = true;
    announce();
  }
});

await app.connect();
```

Only a finite `createdAt` triggers the block. It stores the value as `orderKey`, keeps `seq` if that is finite too, marks the key final, and calls `announce()`, her function that broadcasts the key to sibling copies.